**Q: I haven't hooked up any Zoom MCP servers yet. My understanding is that the Zoom plugin for Claude is still usable without them. Is that true?**

Yes. The Zoom plugin, found at `partner-built/zoom-plugin` in Anthropic's `anthropics/knowledge-work-plugins` repository, works standalone from its bundled skills, which sit under the `skills/` directory.

The MCP servers add to that baseline. In the README's own word, the plugin gets "supercharged" when Claude can use the bundled Zoom MCP servers defined in `.mcp.json`. To learn about those connectors, read `CONNECTORS.md` in the plugin's directory. When you do decide to use the servers, first export bearer tokens for the Zoom surfaces you want Claude to use.